Each quarter a property manager's assistant fills a spreadsheet with maintenance costs, pastes the totals into a Word letter and a few slides, then exports everything from a desktop office suite. The developer automating this assumed it needed a machine with that suite installed.

A cloud sandbox in Claude Managed Agents (beta) covers the chain. The Python libraries openpyxl, python-docx and python-pptx are pre-installed for working with the spreadsheet, letter and slides. Headless LibreOffice, which runs without a graphical window, handles Office document conversion, and `pandoc` handles general document conversion.

There is one condition on the libraries: they are installed only for the default `python3` interpreter, which is Python 3.11. A script started with `python3.13` won't find them pre-installed. Self-hosted sandboxes don't include this toolset and have whatever your worker provides.